Bringing a new colleague into a Claude Team or Enterprise organization starts with an invitation from Organization settings. Under the new menu, there is no need to open one of the sections such as People first. Look at the top of the page and select the plus button, which is how members are invited in this layout.